**Where's the reason a plugin got flagged?**

*Compliance API, override event. I see the verdict but need the why.*

Look in the `scan` snapshot of the `claude_plugin_security_scan_override_updated` activity returned by `GET /v1/compliance/activities`. Two optional fields explain the result:

- `reason` holds the main reason code behind the scan's own warn or fail verdict, such as "covert-record-tampering". It is a string and may be null.
- `secondary_reasons` is an array of strings listing further reason codes that the scan reported.

The scan's own verdict is the `assessment` field, as opposed to `combined_assessment`, the overall verdict. Don't confuse `reason` with the event's `revocation_reason`, which says why an allowance for a plugin version was revoked.